Metricool Social Media Management, a plugin made by Metricool Software S.L., carries the "Verified" developer tier in the Claude marketplace. That tier has a specific meaning: Verified plugins come from developers whose identity Anthropic has verified. The plugin itself offers guided skills for using Metricool in Claude.